**Question from someone converting a curl habit:** I normally call this service with a user:password pair where the part after the colon is blank. In a Claude Tag Bundle credential, do I simply drop the password field?

**Answer:** Keep the field and make it empty. HTTP Basic authentication corresponds to the `basic` credential type, which requires both `username` and `password`; the password is allowed to be an empty string, but it has to be present.

```json
"auth": {
  "type": "basic",
  "username": "YOUR_API_KEY",
  "password": ""
}
```

Some services take their API key as the username, as in this example. Both fields are secret, so neither shows up in responses. The Claude Tag API is in beta and restricted to Claude Enterprise organizations.